The build that Andre looks after writes its output to `/tmp/build`, downloads packages from npm and calls services on example.com subdomains. He wants the commands Claude Code runs to be confined, without cutting the build off from those three things.

Claude Code's `sandbox` setting sandboxes commands and lets him list what they need. Andre adds it to the team's `.claude/settings.json` at the top of the repository:

```json
{
  "sandbox": {
    "enabled": true,
    "filesystem": {
      "allowWrite": ["/tmp/build"]
    },
    "network": {
      "allowedDomains": ["registry.npmjs.org", "*.example.com"]
    }
  }
}
```

`"enabled": true` turns the sandbox on. The `allowWrite` list under `filesystem` makes the build directory writable. The `allowedDomains` list under `network` pre-allows the npm registry and example.com domains. Another team would swap in its own build path and domains, since these values are examples and not a recommended baseline.